A bootstrapped database-tooling company watches its token bill closely, yet customers complain that its Claude Fable 5.2 coding agent goes quiet. Two techniques address this at different prices.

One is a reminder that the agent loop appends after several silent tool-calling steps, on platforms with mid-conversation system messages. It is a turn-scoped system message (`clear_at: "next_user_message"`, beta, header `mid-conversation-system-clear-at-2026-08-21`):

```text
The user hasn't heard from you in a while: say in a few words what you're doing, then continue.
```

On multi-turn coding tasks in Anthropic's testing, it roughly halved the longest silent stretch, and neither tokens nor time rose noticeably.

The other is system prompt text requesting an opening line, brief updates and a closing recap. Output tokens per task went up by roughly 20 percent with it. It is intended for cases with a human directly in the loop.